**Q: I've been reading through the WPF Zoom Video SDK sample and noticed it pushes bitmaps through a PNG in a MemoryStream. Is there a quicker way, and is anything else off in its image code?**

The production quality review in the Zoom plugin's "UI Integration Guide for Zoom Video SDK Windows" (Anthropic's knowledge-work-plugins repository) flags that MemoryStream PNG conversion in ZoomVideoSDK.WPF as a medium-severity issue and recommends `Imaging.CreateBitmapSourceFromHBitmap` for speed. The guide's version calls `DeleteObject(hBitmap)` afterward to prevent a GDI handle leak. At info level, the review also notes that the `WriteableBitmap` error bitmap draws no text and suggests considering `DrawingContext`.